Adding `text_editor_20250728`, a version of Claude's text editor tool for viewing and editing files, to a Messages API request raises the input token count beyond the base tokens. The size of the increase depends on the model. Claude 4.7 and later models need 974 additional input tokens, and so does Claude Mythos Preview. Claude 4.6 and earlier models need 745. This entry in the `tools` array is what adds the overhead:

```json
{
  "type": "text_editor_20250728",
  "name": "str_replace_based_edit_tool"
}
```